**Reusing image URL code on Amazon Bedrock**

*My app passes image links to the Claude API, and some images are referenced by file ID. We're moving to Amazon Bedrock. Those blocks should carry over unchanged, right?*

They won't. Amazon Bedrock, bedrock-runtime included, supports just one image source for Claude: base64-encoded data embedded in the request. The `url` source type is unavailable there, and so is the `file` source type, which references a `file_id` from a Files API upload. Claude Models on Google Cloud (Google managed) has the same restriction.

Encode each image as base64 and send a block of this shape, shown in Python with `image1_data` holding the encoded string:

```python
{"type": "image", "source": {"type": "base64", "media_type": "image/png", "data": image1_data}}
```